A data analyst reading through a balance comparison script wonders why every token quantity gets converted before it is subtracted or multiplied, when the values already look like numbers.

In TRES Finance balance data, the `amount` field is returned as a string, not a number. The tres-asset-balance-validation skill in the TRES Finance plugin for Claude Code therefore tells Claude to always cast it with `float()` before doing arithmetic. The field comes from the `balances` block of the `internalAccount` query:

```graphql
balances {
  amount
  asset {
    symbol
    contract { identifier }
  }
  fiatValue { value unitPrice fiatCurrency }
}
```

The cast has to come before calculations such as the skill's fiat delta between TRES and DeBank:

```python
delta_fiat = abs(tres_amount - debank_amount) * price
```